**Looking up external key configs**

Seeing which external key configs exist in your organization takes a `GET` on `/v1/organizations/external_keys` in Anthropic's beta Organization API, an operation called List External Keys. If you already know the ID of the config you want, put it at the end of the path as `GET /v1/organizations/external_keys/{external_key_id}`. That single-config lookup is named Get External Key.